**Q: How much migration work is Claude Opus 4.7 to Claude Opus 4.8? Do I get `budget_tokens` back, and is there a surcharge for long prompts?**

The work is small: swap the model ID to `claude-opus-4-8` and re-tune your prompts. Claude Opus 4.8, the most capable model in the Opus 4 series, has the same API surface as Claude Opus 4.7 and adds no new breaking changes. That also means `budget_tokens` does not come back. On both models thinking is adaptive only, and sampling parameters and `budget_tokens` are removed.

Each has a 1M context window. On Claude Opus 4.8 that window is billed at standard API pricing, with no long-context premium.